**Five tasks Claude can be asked to do in freee**

Logging work hours, computing client margins, importing estimates kept in spreadsheets, calculating complex payroll allowances and generating financial reports are five example tasks, each tied to a different freee product. Work hours go into freee Project Management, margins are computed in freee Sales, and spreadsheet-based estimates are imported into freee Invoicing. Payroll allowances belong to freee HR and financial reports to freee Accounting. These examples come from the Claude marketplace listing for the freee plugin, which says they are done by describing the need.